A crossword app generates hints with Claude through Amazon Bedrock. One morning several calls fail, and a new developer starts drafting an email to Anthropic. He adds a second question about how the submitted clues are handled.

Both questions belong with AWS. For Claude in Amazon Bedrock (the `bedrock-mantle` endpoint), support comes from AWS Support or your AWS account team. The request should contain two things:

- the AWS account ID
- the `request-id` from each failed API response

He should collect those `request-id` values before opening the case.

Amazon Bedrock also governs data handling for this service. The details are in AWS's "Data protection in Amazon Bedrock" page at https://docs.aws.amazon.com/bedrock/latest/userguide/data-protection.html. The service runs on AWS-managed infrastructure, and Anthropic personnel have no access to the inference infrastructure.